To correct a date, reword some text or fill in a form in a PDF, people often convert the file to Word first and then turn it back into a PDF. A Claude user can skip that conversion in both directions by editing the PDF in place from the chat. This is one of the capabilities listed for the PDF.net plugin, which connects pdf.net to Claude.